**Three pieces of info landed in my inbox: a route called `docs`, a domain `abc123.tunnel.anthropic.com`, and "path is /mcp". How do these become something claude.ai accepts?**

Join them in that order to get the custom connector URL for an MCP server behind a Claude Enterprise MCP tunnel:

```
https://docs.abc123.tunnel.anthropic.com/mcp
```

The route name (`docs`, the name that the tunnel stack maps to your internal server) comes first as a subdomain. The tunnel domain follows, and you can confirm it on the tunnel's page. The MCP server's own path goes at the end. Each MCP server needs one custom connector, so a second server on the same tunnel gets a separate connector with its own URL, built the same way from its route name and path.